When the lifts closed for the season, a ski resort's developer froze the agent that writes snow reports, expecting file expiry to freeze along with it. The question now is which setting decides how long the untouched folders survive.

On a self-hosted Claude Managed Agents server, idle time can keep counting while an agent is paused, so a pause is no guarantee for `/workspace` volumes, the storage for session files. Where the idle limit lives depends on the deployment:

* **Docker Compose:** `CMA_SANDBOX_WORKSPACE_KEEP` in `.env`, with a default of 7 days.
* **Kubernetes:** `dispatcher.retentionDays`, whose days restart from zero only if the dispatcher recorded the pause.

Before reopening, an administrator can reset each session's idle time with an update session request that changes nothing, sent once the agent is `paused` and just before unpausing.